# Line-by-line commentary on a Messages call that replaces `completions.create`

Below is the `anthropic` Python SDK 1.x form of the Text Completions request `client.completions.create(model="claude-2.1", max_tokens_to_sample=256, prompt=f"{HUMAN_PROMPT} Why is the sky blue?{AI_PROMPT}")`, where the two constants marked the human and AI turns.

```python
message = client.messages.create(
    model="claude-opus-5-6",
    max_tokens=256,
    messages=[{"role": "user", "content": "Why is the sky blue?"}],
)
print("".join(block.text for block in message.content if block.type == "text"))
```

`client.messages.create(` takes over from the removed completions method. For an old call that set `stream=True`, the counterpart is `client.messages.stream(...)` and its `text_stream`.

`model="claude-opus-5-6"` stands in for `claude-2.1`. Retired `claude-2.x` models return a 404 whichever SDK version sends the request; a pinned model that is still served can stay.

`max_tokens=256` holds the same number under a new name, formerly `max_tokens_to_sample=`. A `stop_sequences=` argument, if the old call had one, would appear here with its name and value intact.

`messages=[...]` contains the question alone, with the marker constants gone and the role stated explicitly.

The `print` line accounts for a different response shape. Where `completion.completion` was the output text, `message.content` consists of blocks, and the text lives in those whose `type` equals `"text"`. The generator filters on that type and joins the pieces.

One field is not shown and still merits a look in real code: `stop_reason`. Comparisons against `"stop_sequence"` and `"max_tokens"` carry over to Messages, and `"end_turn"` is the value introduced for a response that completes normally.